**Our company buys everything through a cloud vendor. Is Claude Opus 4.6 only reachable through Anthropic's own API, or do we have options?**

You have options, because Claude Opus 4.6 is offered on six platforms in total. The Claude API is one of them. On the AWS side there are two routes: Amazon Bedrock (bedrock-runtime) and Claude Platform on AWS. Google Cloud also has two, Claude Models on Google Cloud (Google managed) and Claude Models on Google Cloud (Anthropic managed). Microsoft Foundry is the sixth. Keep in mind that Claude Opus 4.6 is a legacy model with the status Active (legacy), and Claude Opus 5.6 is the current Opus model that Anthropic suggests migrating to.